The Files API pattern for summarizing a PDF with the Anthropic Rust SDK has two stages: upload the file, then reference its ID in a message. No beta header is involved.

```rust
let upload = Upload::from_path("report.pdf").await?.content_type("application/pdf");
let file = client.files().upload(upload).await?;

let question = MessageParam::user([
    DocumentBlockParam::from_file_id(&file.id).into(),
    ContentBlockParam::text("Summarize this report."),
]);
let params = MessageCreateParams::new("claude-opus-5-6", [question], 16000);
println!("{}", client.messages().create(params).await?.text());
```

The first two lines send `report.pdf` and keep the returned file object. The rest builds a user message from a document block and a text block, sends it to `claude-opus-5-6` through the Messages API, and prints the reply text.